**Q: I keep pasting the same table names and filter rules into Claude whenever I analyze data. How do I turn that into something reusable?**

That repeated context is the raw material for an Agent Skill, a `SKILL.md` file of instructions that Claude reads when relevant. Work through one task using normal prompting and no Skill, with the instance that will help you author it ("Claude A"). Note what you supply repeatedly.

Afterward, pick out the context that similar tasks would also need. In a BigQuery analysis, that might be table names, field definitions, common query patterns, and filtering rules like "always exclude test accounts". Then ask Claude A: "Create a Skill that captures this BigQuery analysis pattern we just used. Include the table schemas, naming conventions, and the rule about filtering test accounts."